**One of our developers has a Standard seat on our older seat-based Claude Enterprise plan and can't use Claude Code. I assumed every Enterprise seat came with it?**

That assumption doesn't hold on legacy seat-based Claude Enterprise plans. Those plans have two seat types, Standard and Premium, and only Premium includes Claude Code access. A Standard seat does not.

The fix is to assign your developer a Premium seat, and to do the same for anyone else who needs Claude Code. Seat types are changed under Organization settings > Members in the admin console, by someone with the Admin role or above. This Standard/Premium split applies to the legacy seat-based pricing model; usage-based plans use different seat types.